**`validate_form.py` versus generated validation code**

`validate_form.py` is an example of a script that an author writes and bundles in an Agent Skill to handle a deterministic operation. The alternative, asking Claude to generate validation code, is the less preferred choice. Pre-made utility scripts are more reliable than generated code, save tokens and time, and ensure consistency across uses. The general rule for Skill authors is to prefer scripts for deterministic operations.